Three rewrites of "keep the second model's feedback concise" have barely changed the length of the advice in a genealogy research agent.

The wording talks about the model instead of to it. In the Claude advisor tool (beta, header `advisor-tool-2026-03-01`), an executor model does the task and a stronger advisor model supplies guidance. The advisor receives the system prompt and the user messages as quoted context about the executor's task, so an instruction aimed straight at the advisor is followed much more reliably than a third-person description.

Of the placements Anthropic tested, a line in the user message was the most effective:

```text
(Advisor: please keep your guidance under 80 words. I need a focused starting point, not a comprehensive plan.)
```

The word limit is soft, and the advisor can exceed it. A hard ceiling requires `max_tokens` on the Messages API tool definition.